Agentic coding is described in Anthropic's "The founder's playbook: Building an AI-native startup" as "the engineer who's always available, never blocked." With agentic coding tools, the playbook says, an aspiring founder describes what they want to build in plain language and directs AI to generate, test, debug and refactor a production-grade codebase at the speed and scale of a full engineering team. Building software previously required a technical co-founder, a contract dev shop, or a long enough runway to hire an engineering team.